`client.beta.environments.create` in the Anthropic Python SDK creates a Claude Managed Agents environment, and a config of `{"type": "self_hosted"}` makes it one whose tools run on your infrastructure. The method is in the SDK's beta namespace.

```python
client = anthropic.Anthropic()

environment = client.beta.environments.create(
    name="self-hosted", config={"type": "self_hosted"}
)
```

That one field is the entire config. Sub-fields for pool, capacity or networking do not exist, since you control those on your side.